Where the eager input streaming flag goes in a Claude API TypeScript project depends on the installed `@anthropic-ai/sdk` version. From 0.136.0 on, it sits among the helper's options. On earlier versions, build the tool first, spread it into a new object, and add `eager_input_streaming: true` beside it. The helper in both cases is the beta function `betaZodTool`, and this example shows the pre-0.136.0 form.

```typescript
const getWeather = {
  ...betaZodTool({
    name: "get_weather",
    description: "Get current weather for a location",
    inputSchema: z.object({ location: z.string() }),
    run: async ({ location }) => `72°F and sunny in ${location}`,
  }),
  eager_input_streaming: true,
};
```